Nadia charges Claude costs back to departments at a manufacturer on Claude Enterprise. One designer moved from the product group to the marketing group mid-month, and Nadia wonders which department's report will show his spending.

The `rbac_group_ids[]` filter of the legacy `GET /v1/organizations/analytics/user_cost_report` endpoint (scope `read:analytics`) limits results to usage attributed to specific RBAC groups. It takes up to 100 values, either tagged group IDs of the form `rbac_group_...` or bare group UUIDs.

Matching goes by date: a row matches when the user belonged to any listed group on the UTC day the usage occurred. The designer's usage from days in the product group therefore matches a product filter, and his usage from days in marketing matches a marketing filter. Usage with no group attribution never matches this filter, so Nadia's department reports omit it.